**What a successful configuration update returns**

After a successful call to `POST /v1/organizations/claude_code/managed_settings/configuration`, a Claude Enterprise organization using the beta Claude Code Managed Settings API gets the configuration back. In an example response with status `200`, the mode appears as an object in `mode`, a timestamp in `mode_updated_at`, an array of RBAC Group identifiers in `rbac_group_order` and the order's version string in `rbac_group_order_version`. The `type` field there reads `"claude_code_managed_settings_configuration"`. The name of this return object is `BetaClaudeCodeManagedSettingsConfiguration`.